**Q: Spinach AI plugin for Claude: which tools does it come with?**

It provides three tools, named TestConnection, Search and Fetch. Those are the names shown under the "Tools" heading of the Spinach AI listing in the Claude marketplace on claude.com. The plugin as a whole connects Claude to a user's Spinach AI meeting history, and according to the listing it lets users access summaries, key decisions and action items from team syncs, ask Claude about recent discussions, track open tasks and recall specific project details.